**Questions In-House Counsel Ask About ai-tool-handoff**

ai-tool-handoff is a skill in the corporate-legal plugin of Anthropic's claude-for-legal repository. It manages sending contracts to bulk-review tools such as Luminance or Kira.

*What brings the skill into play?*
Its description lists three phrases, "send to Luminance", "bulk review" and "AI extraction". It also applies when diligence-issue-extraction, another skill in the plugin, runs into a high-volume category.

*Does it send documents out straight away?*
No. Claude is told to try `/corporate-legal:tabular-review` beforehand. The skill's reasoning is that for jobs within the reach of the user's environment (a few hundred documents, a defined column schema), native tabular review has quicker setup, no per-document cost and work product that stays local. An outside tool is for a corpus that is genuinely too large, a team with an existing license and workflow, or a matter requiring a tool with a validated provenance chain.

*Can the tool's results go into findings unchecked?*
That happens only at the "use as-is" trust level, where output is ingested directly into diligence findings. The practice-level CLAUDE.md, the plugin's configuration file, must specify that level, which the skill says is rare.

*Will I be asked which matter I am working on?*
That depends on `## Matter workspaces` in the same file. In-house users have it disabled by default, so practice-level context is used. If it is enabled and no matter is active, Claude asks, offering `/corporate-legal:matter-workspace switch <slug>` or `practice-level`. It loads the active matter's `matter.md` and saves outputs in the matter folder. Other matters' files stay unread unless `Cross-matter context` is `on`.